An event planner named Ingrid finished a local Cowork session in spring and wants to look back at it when the autumn conference comes around. A colleague warned her that Claude Code wipes transcripts after 30 days, so she began pasting conversations into a notes file.

Cowork transcripts follow their own retention rule, separate from the age-based cleanup that the `cleanupPeriodDays` setting controls. Claude Code doesn't delete the transcripts of a closed local Cowork session, however old they are.

Ingrid should know two limits on that. First, Claude Desktop can delete those transcripts itself, for example under the HIPAA configuration. Second, while a Cowork session is open, Claude Code can delete transcripts that the session no longer uses, such as when `cleanupPeriodDays` from managed settings is in effect in that session.